`{type: "agent", id, version}` is the form of a Claude Managed Agents session's `agent` field that pins the session to one specific agent version. Versions arise from updates: each `POST /v1/agents/{id}` that changes the agent creates a new immutable version. Pinning makes runs reproducible, because the session uses exactly the configuration of the named version. The string shorthand, `agent: "agent_abc123"`, uses the latest version instead. Store both `agent.id` and `agent.version` when creating the agent.